Vast numbers of long-unnoticed bugs would be found by AI models and chained into working exploits in the months after Jason Clinton's CISO guide to agentic AI, according to the expectation Anthropic stated there. Clinton, the company's Deputy CISO, ties this to AI shrinking the gap between a vulnerability's existence and a working exploit. His guide keeps to internal risks and leaves this external threat to another Anthropic document, "Preparing your security program for AI-accelerated offense."